**Q: `messages.parse` came back without errors. Which attribute has my result?**

`response.parsed_output`. In the Anthropic Python SDK, when `client.messages.parse(...)` is called with an `output_format`, the parsed structured result is available on that attribute of the returned object. This is the structured outputs feature, where Claude's response follows a JSON schema sent with the request, here defined by a Pydantic class:

```python
from pydantic import BaseModel

client = Anthropic()

class APIError(BaseModel):
    code: str
    detail: str

response = client.messages.parse(
    model="claude-opus-5-6",
    max_tokens=1024,
    output_format=APIError,
    messages=[{"role": "user", "content": "Write an API error for an invalid email."}],
)

print(response.parsed_output)
```

The last line prints the parsed result for the `APIError` schema, which has the fields `code` and `detail`.